**Three ways to extend an agent in Claude Managed Agents**

Developers who want a Managed Agents agent to do more have three extension patterns to pick from. They can define custom tools, they can mount resources with `resources=`, or they can direct the agent to an outside server that speaks the Model Context Protocol. That third option, in which the tools live on an external protocol server and the agent is simply pointed at it, is called an MCP toolset.